The on-call engineer at a restaurant chain has muted a noisy control by hand, and now there is no rule for turning its alerts back on.

Claude Platform's Compliance API gives the daily Security posture check both halves of that rule. Placeholders for decision-table row 9 (accepted risk while the check passes), row 11 (a missing `control_failed` attestation), and row 15 (most likely cleared) are stand-in records keyed on the control alone. While one of them is unresolved, flag nothing more for that control. Resolve it on any of three events: a newer activity arrives from the Activity Feed, the attestation shows in the Security posture endpoint's response, or two runs in a row fit another row of the decision table. The engineer can replace the manual mute with a lookup for an unresolved placeholder on the control.